**`resource` claim and `resource` parameter**

In Enterprise Managed Auth for Claude connectors (auto-connect, on Team and Enterprise plans), `resource` can appear in two places: as a claim in the identity assertion, the signed JWT that Claude presents, and as a parameter on the request. The connector's authorization server must refuse the request when either one isn't among the developer's own servers. A correct value in one place doesn't excuse a wrong value in the other. This is one of the refusal cases to check before launch.